A freelance developer building a polling tool for a training company found that functions he expected from Zoom seemed not to exist. He assumed the library was broken or outdated.

The first check in the Zoom Apps SDK preflight runbook, part of the partner-built Zoom plugin in the anthropics/knowledge-work-plugins repository, points somewhere else. Two things need confirming. First, the app type in the Zoom Marketplace must be Zoom App. Second, the app must be running in the expected running context, meaning the place inside the Zoom client where it is open, such as `inMeeting`, `inMainClient` or `inWebinar`.

The reason is that a context mismatch often looks like missing APIs. If the developer expects the tool to run `inMeeting` but has opened it `inMainClient`, the symptom can resemble a missing function. He should confirm the Marketplace app type and the actual context before digging further.